Anthropic-held client credentials on a Claude directory listing don't guarantee that the developer's OAuth client is the one used. For new connections, Claude checks three places in order and takes the first client it finds:

1. A client that an admin in the user's organization entered for the server's URL, such as when adding the server as a custom connector
2. The client the developer entered in the developer portal
3. A client that Anthropic set up for the server's URL

When the organization's or Anthropic's client ID differs from the listing's, sign-in fails rather than moving to the next client.